`session.status_idled` and `session.status_terminated` are the event types that the Linear × Claude Managed Agents setup guide (anthropics/claude-quickstarts) names for the Anthropic webhook subscription. It advises subscribing only to the types you need, not to "All events". The advice follows from the fact that a workspace webhook fires for every session in the workspace. For production, the guide suggests considering a dedicated Anthropic workspace, so that there are no unrelated sessions to discard.